The `web_fetch` tool definition is both the switch and the settings holder for web fetch in the Claude Messages API. Adding it to the request's `tools` lets Claude retrieve webpages and PDF documents. Options such as `max_uses`, domain lists, `citations` and `max_content_tokens` are placed on that same definition. This request fragment sets two of them:

```json
{
  "tools": [
    {
      "type": "web_fetch_20250910",
      "name": "web_fetch",
      "max_uses": 5,
      "citations": { "enabled": true }
    }
  ]
}
```